**Troubleshooting: Enterprise Frontier Safeguards on Google Cloud's Agent Platform**

Enterprise Frontier Safeguards (EFS), a beta feature, keeps encrypted copies of covered prompts and responses in Cloud Storage buckets that belong to your Google Cloud project. The entries below address common points of confusion during setup.

**I set a bucket, but EFS isn't using it.** Setting the bucket and opting in are separate steps. EFS begins to use a bucket only once the project has been opted in, and the setup guide from your Anthropic account team describes how. If the project is opted in already, compare your traffic against the guide: only the endpoints and models listed there are covered, and batch prediction is excluded.

**I can't find the data controls API on Agent Platform.** It isn't there. The data controls API (beta), which sets Cloud Storage buckets and optional Cloud KMS keys for a project, is called on the Claude API.

**I'm unable to set keys or buckets.** Review the requirements. Anthropic must have approved you to set them. Your Claude Console organization must be one that no cloud provider manages. You also need proof of ownership for each project involved, which includes projects that send requests as well as projects that hold a key or a bucket.

**The EFS pages on Transcripts describe the Claude Console, not my platform.** That is expected. The general pages on storage, keys, Transcripts, and Safety Cases are written for the Claude Console, and your account team is the place to take those questions for Agent Platform.